**Q: How do I page through Claude Enterprise spend limits? I changed a filter halfway and got "cursor does not match current query parameters".**

In the Claude Enterprise Admin API (public beta, for Enterprise organizations with usage credits enabled), `GET /v1/organizations/spend_limits/effective` and `GET /v1/organizations/spend_limit_increase_requests` paginate with an opaque cursor. The first request returns up to `limit` rows plus a `next_page` value. Pass that value unchanged as the `page` parameter on the next request, and repeat until `next_page` is null.

A cursor is bound to the filters that issued it. Changing `user_ids[]`, `status[]` or `actor_ids[]` and sending an old cursor produces the 400 error you saw. Start a new sequence from the first page whenever filters change, and never parse, modify or construct a cursor yourself.